**Proving one event is in the log**

A real-estate listing platform keeps copies of its Access Transparency events. An analyst wants cryptographic evidence that one particular event was committed to the record, beyond having seen it in a feed.

The Access Transparency transparency log (beta) offers an inclusion proof: hashes linking one entry to a signed checkpoint, the statement that commits to all entries. It comes from the Compliance API at `GET /v1/compliance/transparency_log/inclusion?leaf_index={index}`.

```bash
curl --fail-with-body -sS -G \
  "https://api.anthropic.com/v1/compliance/transparency_log/inclusion" \
  --data-urlencode "leaf_index=41" \
  -H "x-api-key: $ANTHROPIC_COMPLIANCE_ACCESS_KEY" \
  -H "anthropic-version: 2026-10-21"
```

`leaf_index`, the event's position in the log, is mandatory and takes an integer from zero upward. The other parameter, `organization_id`, is a string and can be omitted. The key and scope are the ones used for the Activity Feed.